With async tools on the Claude API, an application answers a call to a slow user-defined tool with a `tool_result` block before the tool finishes, and it sends the tool's output later. The feature is optional. An application that adopts it has to change the standard client tool loop, the `while` loop that runs tools for as long as `stop_reason` is `"tool_use"`.